**We're standardizing the devcontainer.json for our team's repos and adding Claude Code. What setup does Anthropic suggest as the default?**

For most setups, the notes for the claude-code feature in Anthropic's anthropics/devcontainer-features repository recommend listing two features explicitly: the Node.js feature and the Claude Code feature. In devcontainer.json that looks like this:

```json
"features": {
    "ghcr.io/devcontainers/features/node:1": {},
    "ghcr.io/anthropics/devcontainer-features/claude-code:1": {}
}
```

The first entry adds Node.js, which the claude-code feature requires. The second installs the Claude Code CLI globally in the container. Note that the two paths differ: the Node.js feature is under `ghcr.io/devcontainers/features`, while the Claude Code one is under `ghcr.io/anthropics/devcontainer-features`.